**Why a session opens on Opus 5.5 when the default is Opus 5.6**

Someone whose account default model or saved `opus` alias would give them Opus 5.6 can find a fresh terminal, VS Code, or Agent SDK session running Opus 5.5 instead. With Claude Code on the Anthropic API or a subscription plan, this happens because fast mode is turned on. Opus 5.6 lacks generally available fast mode there, so Claude Code substitutes Opus 5.5 and bills at fast mode rates until Opus 5.6 is selected. In a background session no substitution occurs, which leaves Opus 5.6 working at standard speed.